**Q: If I block a model with PreModelSwitch, that only catches someone typing `/model`, right? They could just go through settings instead.**

No, the coverage is wider than that. In Claude Code v2.1.251 or later, PreModelSwitch hooks run before these requested model changes are applied:

* `/model <name>` and the `/model` picker
* the model picker opened with `Option+P` or `Alt+P`
* the Model setting in `/config`
* turning on fast mode, when doing so changes the session's model
* a `set_model` request, or a model change inside an `apply_flag_settings` request, sent by an Agent SDK host or Remote Control

Changing the model through `/config` therefore reaches your hook too. The switches that skip it are those Claude Code makes on its own, such as an automatic model fallback.